**How the session budget treats workflow runs**

The session budget caps the spend of a Claude Managed Agents session (beta), and spending by workflow runs, the background multi-agent programs of dynamic workflows, counts toward it. Its amount is in cents, so "500" is $5. You set it when creating the session; one can't be added to a session that already exists. When the session reaches the budget, runs pause. Raising or removing the budget resumes the runs it paused, except those that an interrupt also paused. Dynamic workflows require `multiagent_20261001`, a type Amazon Bedrock doesn't offer.